**The response after a skill version is deleted**

After the Claude API deletes a skill version, the example HTTP 200 body reports `"type": "skill_version_deleted"` alongside an `id` field and a `skill_version_id` field:

```json
{
  "id": "id",
  "skill_version_id": "skill_version_id",
  "type": "skill_version_deleted"
}
```

This reply comes from `DELETE /v1/skills/{skill_id}/versions/{version}`, the Delete Skill Version endpoint in the beta API reference, and the returned object is called `BetaDeletedSkillVersion`.